**Q: I'm pretty new to Claude and I keep seeing "Your library" on the left side of the screen. Is that just a place for artifacts with a fancier name, or does it do something more?**

It holds more than artifacts. Your library is a feature in Claude's sidebar that keeps chats and artifacts together. It took the place of the Artifacts row, so the artifacts are there, but older chats are there as well. The Claude changelog entry of December 14, 2026, describes the purpose as letting you "get back to older chats and your artifacts from one place." The feature is available on Free, Pro, Max, and Ultra plans, on the web and Claude Desktop.